A peak context of 171,935 tokens, identical to the final context, closed the first session of the Claude Cookbook's memory demo (published March 20, 2026) after 8 turns and 0 context events. Four file reads had taken the window from 3,296 tokens to 168,218, and saving notes removed none of it. Shrinking a live window is the job of compaction (summarizing the conversation) or tool-result clearing (dropping old tool output). Neither helps once a new session opens with an empty window, and that later session is where the Claude API's `memory_20250818` tool shows its benefit.